# Worked Example: A Claude Code Session on a Pro Account

Dana subscribes to Claude Pro and uses Claude Code from that account to refactor a small project. She has chosen to let Anthropic use her chats and coding sessions to improve Claude. The steps below trace what Anthropic says applies to her session.

**Step 1: Classify the product.** Claude Code used from a Free, Pro or Max account falls under Anthropic's explanation for consumer products. Had Dana been working through Claude for Work or the Anthropic API, which are commercial products, a different Privacy Center article would describe her situation.

**Step 2: De-linking.** Because Dana allowed this use, her session is automatically de-linked from her user ID before Anthropic uses it. The user ID is an identifier such as her email address. She does not need to request this step.

**Step 3: Filtering.** Anthropic uses tools and processes derived from its work on privacy-preserving analysis tools to filter sensitive data or obfuscate it.

**Step 4: Reducing personal data in outputs.** A further safeguard concerns what Claude writes. Anthropic's post-training techniques help to minimize how much personal data is included in Claude's outputs.

**Step 5: Changing the choice.** A month later Dana wants to reconsider. Consumer users maintain control and can adjust their privacy settings at any time, so she can change her choice whenever she likes.

The same steps hold for a Free or Max user who has made the same choice, and they cover ordinary chats as well as coding sessions.